**Q: Hi all! Our team lead asked me to make a colleague an admin of our Claude workspace from the terminal. Could someone show me the whole command?**

Use the Claude API's Update Workspace Member endpoint, a beta organization endpoint that changes a User's role in a Workspace. Set `WORKSPACE_ID` to the ID of the Workspace, `USER_ID` to your colleague's User ID and `ANTHROPIC_API_KEY` to your key, then run:

```bash
curl https://api.anthropic.com/v1/organizations/workspaces/$WORKSPACE_ID/members/$USER_ID \
    -H 'Content-Type: application/json' \
    -H 'anthropic-version: 2026-10-21' \
    -H "Authorization: Bearer $ANTHROPIC_API_KEY" \
    -d '{
          "workspace_role": "workspace_admin"
        }'
```

The body sets `workspace_role` to `"workspace_admin"`, which is the workspace admin role. A 200 response returns a `BetaWorkspaceMember` object that includes `user_id`, `workspace_id` and `workspace_role`.